Suppose Claude Code edits a file and the outcome is not what the developer expected. The project's git history has not been affected at this stage, since it stays as it was until the developer makes a commit. An uncommitted edit of this kind can be reversed with ordinary git, and the command for undoing it is `git checkout`.